**Code review: an advisor cap that fails**

A pull request tried to limit spending on the advisor tool (`advisor_20260301`, beta header `advisor-tool-2026-03-01`), through which an executor model on the Claude Messages API gets guidance from an advisor model. The author lowered the request's top-level `max_tokens` and wrote this Python definition with Claude Opus 5.6 as advisor:

```python
tools = [
    {
        "type": "advisor_20260301",
        "name": "advisor",
        "model": "claude-opus-5-6",
        "max_tokens": 512,
    }
]
```

**Comment 1.** Lowering the top-level `max_tokens` will not touch advisor output, which is the largest part of the advisor's cost. The field in the tool definition is the right place, and it counts thinking plus text.

**Comment 2.** 512 is under the minimum of 1024. An upper limit exists too: exceeding the advisor model's own output cap gives a 400 error. Suggested replacement:

```python
tools = [
    {
        "type": "advisor_20260301",
        "name": "advisor",
        "model": "claude-opus-5-6",
        "max_tokens": 2048,
    }
]
```

**Comment 3.** The description calls this a budget for the whole request. It is applied separately to every advisor call, so three calls may each use up to 2048 tokens. For a budget that spans the conversation, tally advisor calls in our client and take the tool out of `tools` once the limit is hit. Existing `advisor_tool_result` blocks can stay in the history.

**Comment 4.** You worried that a cap simply chops the advice. The server also hands the advisor its remaining-token budget, so it writes to fit. If it does run out, the `advisor_tool_result` content shows `stop_reason: "max_tokens"` for `advisor_result` and `advisor_redacted_result` alike. Please log that field so we can decide whether to raise the cap.